**Q: I've always told new hires that Claude Code shows the login screen during setup no matter what, even if they've already authenticated. A colleague says that's outdated. Who's right?**

Your colleague is right for current versions. What you describe was the behavior before Claude Code v2.1.290, when the login prompt appeared during first-launch setup whether or not the user was already signed in. After updating Claude Code, an earlier sign-in, such as running `claude auth login` before the first session, can skip that prompt. A new hire on an older version should update. On an updated version, the prompt can still show for other reasons, including an expired sign-in or the `forceLoginOrgUUID` and `forceLoginMethod` settings.